Ground rule one of `/claude-api latency-optimize` (the claude-api skill's workflow for cutting time per completed task) defines the evidence behind a claimed improvement. The project's eval, meaning its own test of answer quality, must show that quality held. A measurement must also show that the wait fell. Both results have to come from the workload being optimized. Where the project has no eval, each change keeps the status of a proposal, and any timings are labeled "quality not checked".